**Changing `output_config.effort` mid-conversation with thinking off**

`output_config.effort` can't change partway through a conversation on Claude models that limit effort while thinking is off, as long as thinking stays off (type `"disabled"` or `"between_tools"`). The Claude API returns a 400 error and identifies the message that set the new level by its position, shown here as `messages.N`:

```text
messages.N: output_config.effort 'low' differs from the 'high' in effect before it; effort cannot change when thinking is disabled on this model. Use effort 'high', or enable thinking.
```